**Our team just blocked a few Purview labels in Claude. Can people still see anything about those files, and what isn't covered at all?**

Some details stay visible. In Claude's public beta for blocking Microsoft 365 content by Microsoft Purview sensitivity label, announced November 18, 2026 for Enterprise plans, file listings and search can still show a blocked file's name, or a blocked email's subject, sender, and date. The block targets the content itself. Four kinds of content fall outside it entirely: Teams messages, calendar events, transcripts, and SharePoint pages.